**What are "detection skills"? A colleague sent me detectionskills.io with no context.**

Detection skills are an open standard introduced by Vega, an agentic cyber defense company, and built on Anthropic's Agent Skills format. The standard lets cyber defense engineers codify their expertise as an agentic loop that covers how to triage, investigate and optimize a detection. That guidance is written when the detection is authored and is then applied to every alert. Vega released the standard at detectionskills.io, which enables security teams across platforms to encode their judgment and share it with the community.